Mei, an engineering manager, is deciding how her team should give Claude Code their debugging checklist for one web framework. She has two requirements: nobody should have to remember to trigger it, and it should stay away when the work has nothing to do with debugging.

Claude Code can be customized with `CLAUDE.md` files, slash commands, and skills. A `CLAUDE.md` file loads into every conversation, which fails her second requirement. A slash command must be typed explicitly, which fails her first. Skills are unique among the three in being both automatic and task-specific. A skill is a folder whose `SKILL.md` file has a name, a description, and instructions, and it loads on demand when a request matches. Mei writes the checklist as a skill and describes it as being for debugging that framework.